A command-line script that labels Claude's reasoning and then its answer has to tell the content blocks of a response apart. Reasoning blocks arrive ahead of the text block. With the Anthropic PHP SDK they can be spotted by comparing `$block->type` to `'thinking'`, or by an `instanceof` test that also narrows the type for PHPStan. The class in that test is `ThinkingBlock`.

```php
use Anthropic\Messages\ThinkingBlock;

foreach ($message->content as $block) {
    if ($block instanceof ThinkingBlock) {
        echo "Thinking:\n{$block->thinking}\n\n";
    } elseif ($block->type === 'text') {
        echo "Answer: {$block->text}\n";
    }
}
```